`->value` on an enum case gives you the right operand for testing an enum-typed property in v1 of the Claude API PHP SDK, which uses API version `2026-10-21`. The SDK stores a case passed to `with()` as its value, so the test has to use the value as well:

```php
$tool = CodeExecutionTool20250825::with(allowedCallers: [AllowedCaller::DIRECT]);

in_array(AllowedCaller::DIRECT->value, $tool->allowedCallers, true);
```

Leaving off `->value` makes this `in_array` call return false, and the SDK throws nothing to warn you.